**I assumed an expired claude.ai login always stops Claude Code, but mine kept answering. Who is paying for those requests?**

An expired login doesn't always halt things. If you saved another credential, Claude Code can send requests with it once the claude.ai login has expired. One example is a profile (a named credential configuration file) created by running `ant auth login` with the `ant` CLI. Those requests are billed to the organization that the other credential belongs to.

The fallback isn't guaranteed on every plan. Team and Enterprise users can still get `Login reached its time limit` or `Login expired` errors despite having a second credential saved. Run `/login` to return to your claude.ai account.